**Why a thinking count may not match the visible thinking text (TypeScript Agent SDK)**

The thinking text in a response body can be shorter than the raw reasoning a model actually produced. One number in the Claude Agent SDK for TypeScript measures the raw reasoning instead of the returned text. The API re-tokenizes that raw text to compute it, so a gap of a few tokens from the exact generation count is possible. The number sits on the `Usage` token statistics, from TypeScript SDK v0.3.228, as `output_tokens_details.thinking_tokens`.

```typescript
// Inside output_tokens_details on Usage
thinking_tokens: number
```